**A Windows laptop with a Linux toolchain**

Mei-Ling's employer issued her a Windows laptop, but her project builds with Linux tools she installed in a Linux distribution on that same machine. Her scripts expect Linux paths, and she wants Claude to run them just as she does.

The matching choice in the Code tab of Claude Desktop, the app's home for Claude Code, is the **WSL** environment. Each session has an environment that determines where Claude executes. WSL runs Claude inside a WSL 2 distribution on her own machine, using that distribution's Linux toolchain and native paths.

She makes the choice in the environment selector when starting the session, before her first message. The option is for Windows only, and the distribution it runs inside is WSL 2. Unlike an SSH environment, which reaches a remote machine, WSL keeps the work on her laptop.